An infrastructure lead at an engineering firm already has Claude connected to her data security tools. Reading about a new way to screen attachments, she asks whether it has switched itself on, and whether her tools must receive whole documents when she only cares about each file's classification tag.

The answer to both is no. Her existing connection uses inference hooks in Claude Enterprise, and the new capability is file checks, in beta as of December 9, 2026, which let her tools allow or deny files attached in chats and projects. File checks are off by default for existing inference hook customers, so they don't run until they are turned on. Sending file content is a separate setting. By using file checks with that setting off, her firm can check Microsoft Purview sensitivity labels without sending the file itself.